**Q: Block nonessential telemetry is on in our Enterprise Admin Console. Why is Claude Code still hitting Datadog at sign-in?**

The cause is the order of events. Claude Code in the terminal downloads **Block nonessential telemetry** along with your other settings, and that download comes after the sign-in. During the sign-in to your Enterprise Admin Console organization, Claude Code doesn't have the setting yet.

As a result, the sign-in itself sends some usage metrics even with the setting on. They go to two places: `api.anthropic.com`, and Datadog at `http-intake.logs.us5.datadoghq.com`. Error reports are a different category, and a session under your console settings sends none of those.